To stop every new Claude Desktop SSH session in an Amazon Bedrock deployment from signing in with an AWS profile on the host, an administrator can have those sessions refused except where a launcher on the host starts Claude Code. The method is to move the device's AWS files to a folder outside the user's home directory and set `inferenceBedrockAwsDir` to that location. Deployments that use a single sign-on profile need a different option, since such a profile has to remain in `~/.aws`.